**Why does retrieving one memory show its text while listing memories in my Claude Managed Agents memory store doesn't?**

The defaults differ. In the beta Memories API, `BetaManagedAgentsMemoryView` sets whether a `memory` or `memory_version` in the response includes its `content`, and it takes one of two values, `"basic"` or `"full"`. Retrieve operations default to `full`. List, create and update operations default to `basic`.

You can use `full` on a list operation, with one limit to plan for: list operations then return at most 20 items per page, so a longer list of memories is spread over more than one page.